**Worked example: registering a Ruby MCP server in Claude for Desktop on Windows**

Priya has finished the Model Context Protocol (MCP) weather server written with the Ruby SDK. In a terminal she starts it with `bundle exec ruby weather.rb`, and it listens for messages from MCP hosts. She now wants Claude for Desktop, acting as the host, to launch it.

On Windows the configuration lives at `$env:AppData\Claude\claude_desktop_config.json`. She opens it from PowerShell with VS Code, knowing that she must create the file if it is missing:

```powershell
code $env:AppData\Claude\claude_desktop_config.json
```

Her colleagues would find the file at `~/Library/Application Support/Claude/claude_desktop_config.json` on macOS and at `~/.config/Claude/claude_desktop_config.json` on Linux.

Next she needs the absolute path of her project for the `cwd` field. Running `cd` in Command Prompt from the project directory prints `C:\Users\priya\code\weather`. (The macOS and Linux equivalent is `pwd`.) Inside JSON on Windows she has to double each backslash or switch to forward slashes, and she picks the first option:

```json
{
  "mcpServers": {
    "weather": {
      "command": "bundle",
      "args": ["exec", "ruby", "weather.rb"],
      "cwd": "C:\\Users\\priya\\code\\weather"
    }
  }
}
```

The entry tells Claude for Desktop two things: a server called "weather" exists, and it is launched by running `bundle exec ruby weather.rb` in the directory that `cwd` names. Her terminal command has been split into `command` and `args`.

Priya saves the file and restarts Claude for Desktop, which completes the registration.